**Q: In the Claude beta Messages API, what does the browser toolset's `type` tool actually take as input?**

Its input object is `BetaBrowserTypeInput`, and it has two fields. The required one is `text`, a string holding the characters to type. The optional one is `tab_id`, a string or null that picks the tab to act on. The tool types the string literally at the current focus, so the input has no coordinate or element field: the characters go wherever focus already sits. A minimal input looks like this:

```json
{ "text": "hello world" }
```

Leaving `tab_id` out, as above, sends the typing to the active tab.